# Code review: a member export that stops after 20 rows

The submitted script is meant to save all members of an organization using the Claude API's List Users endpoint:

```bash
curl https://api.anthropic.com/v1/organizations/users \
    -H 'anthropic-version: 2026-10-21' \
    -H "Authorization: Bearer $ANTHROPIC_API_KEY" > members.json
```

**Comment 1: the page size is the default.** With no `limit` query parameter, `GET /v1/organizations/users` returns up to `20` items. An organization with 300 members would be exported only in part. The parameter can go as low as `1` and as high as `1000`, so `limit=1000` cuts the number of requests.

**Comment 2: a larger limit is still a single page.** The script never reads `has_more`, the boolean that indicates whether more results remain in the requested page direction. Since `1000` is the ceiling for `limit`, a complete export has to keep requesting pages while `has_more` is `true`.

**Comment 3: use the cursor the response supplies.** The `last_id` field carries the ID of the final item in `data`, and it is the value to send as `after_id` for the next page:

```bash
curl "https://api.anthropic.com/v1/organizations/users?limit=1000&after_id=$LAST_ID" \
    -H 'anthropic-version: 2026-10-21' \
    -H "Authorization: Bearer $ANTHROPIC_API_KEY"
```

Its counterpart `first_id` works with `before_id` to fetch the previous page, which a forward-only export does not need.

**Comment 4: handle null.** The type of both `last_id` and `first_id` is string or null. Please guard `$LAST_ID` so that the loop never sends a null as a cursor.